**How long do in-flight tool calls get when a tunnel client shuts down? Claude Enterprise MCP tunnel.**

Up to 60 seconds. Once a tunnel client begins stopping, it does two things: it takes no new requests, and it gives the calls that are already open as long as 60 seconds to end.

You meet this behavior whenever you deploy a change that replaces the tunnel client. On Docker Compose, for example, the redeploy command begins with `docker compose stop tunnel-client`, and the host takes no new requests until the open calls end and the new tunnel client connects, unless you use the no-gap procedure. If you deploy with Helm and your open calls need longer, the Helm upgrade options cover giving them more time.